**Can I pick any region for `AnthropicVertex` when the project has EFS on?**

No. With Enterprise Frontier Safeguards (EFS, in beta) on Claude Models on Google Cloud (Google managed), use an endpoint in a region where you saved a bucket, such as `us`. The Python SDK also needs its Google Cloud support installed first. Pass your project ID to the client and the end customer's user profile ID to the request:

```python
from anthropic import AnthropicVertex

project_id = "my-project"
profile_id = "uprof_011CZkZCu8hGbp5mYRQgUmz9"

client = AnthropicVertex(project_id=project_id, region="us")

message = client.messages.create(
    model="claude-fable-5-2",
    max_tokens=256,
    messages=[{"role": "user", "content": "Hello"}],
    user_profile_id=profile_id,
)

print(message)
```

Treat the first such request as a test, and confirm that it reaches your bucket before real traffic follows.